**I'm setting up Nextflow for the bio-research plugin, and I recall it needs Java 11 at minimum. Have I got that right, and what if my machine is picking up a different version?**

You have it right. The installation guide in the nextflow-development skill of Anthropic's bio-research plugin says Nextflow requires Java 11 or later. It checks the install with two commands:

```bash
nextflow -version
java -version  # Requires 11+
```

When the Java version is wrong, the guide's fix is to point the JAVA_HOME environment variable at a Java 11 installation:

```bash
export JAVA_HOME=/path/to/java11
```

Here `/path/to/java11` is a placeholder for wherever Java 11 sits on your system.